While reviewing her company's assistant app, security engineer Fatima notices that it turns every web address into a clickable link, including addresses in the forms that Model Context Protocol (MCP) servers ask it to display.

The elicitation rules give her grounds to tighten this. Elicitation lets a server request user input, in form mode (in-band structured data) or URL mode (an external page). SEP-1036, created 2025-07-22, allows URLs only in the `url` field of a URL mode elicitation request and disallows them in form mode. Being explicit about this improves the client's security posture.

For example, a client could refuse to render a URL as a clickable hyperlink in a form mode request, which reduces the chance that a user clicks a malicious URL sent by a malicious server. Fatima recommends that change. SEP-1036 is preserved as a historical record, and the current MCP specification is authoritative.